Some runs of a grant-proposal drafter on the Claude API failed with errors, and others were cut off before finishing. The developer's averaging code scored those attempts as zero, which made a promising prompt version look worse than the baseline.

A results page beyond `report.html` for an eval hillclimb on Claude Platform (rounds of changes measured on the same eval) keeps such attempts out of the averages. Errored and truncated attempts are counted beside the means, never in them. Means follow the report builder's method: per case over status-ok reps (repeat runs of a case), then over cases, so the page agrees with `report.html`. The corrected row shows the version's mean with a note such as "2 errored, 3 truncated" next to it, keeping quality and failures both visible.